An integrator connects a support agent to his company's ticket system through an MCP server. He planned to attach the server and its credentials on each individual call. The agent will run tools in a loop, and he may sometimes have to pick up a stopped reply manually.

With a message thread (beta) in the Anthropic Go SDK, a conversation kept on the server, he should set these values earlier. Anyone who uses a tool runner (`thread.NewToolRunner(tools)`) or might resume by hand (a `Send` with no messages) should set credentials and MCP servers on the thread when creating it, not per call. He therefore supplies them to `client.Beta.Messages.NewThread(...)`. A resume reuses the stopped call's params for that request only, and per-call values must be passed again after any failed call or broken stream.